**Only two Encounter fields are mandatory**

A FHIR R4 Encounter needs just `status` and `class` to satisfy required-field validation. It can omit `subject` and `period`, because each has cardinality 0..1, and a cardinality that begins with 0 marks a field as optional. Making either one mandatory is a common mistake, according to the fhir-developer skill, a guide to FHIR API development that is part of Anthropic's Claude for Healthcare plugin.